Porting a Python snippet into the PHP portal of a driving school, a developer typed `max_tokens` out of habit and went looking for a separate setting that controls where requests are routed. Anthropic's PHP SDK handles both differently on Amazon Bedrock's `bedrock-runtime` endpoint.

```php
<?php

use Anthropic\Bedrock;

$client = Bedrock\Client::fromEnvironment();

$message = $client->messages->create(
    maxTokens: 256,
    messages: [
        ['role' => 'user', 'content' => 'Hello, world']
    ],
    model: 'us.anthropic.claude-opus-4-6-v1',
);
```

The named arguments are `maxTokens`, `messages` and `model`. Routing comes from the prefix on the model value: `us.` selects US regional routing and needs a region it covers, such as `us-west-2`, while `global.` selects dynamic global routing. Claude Opus 4.6 is numbered 4.6 or lower, so the SDK should be pinned to a version before API version `2026-10-21`, which can cause a 400 error for it.